**The "Claude Code Review" example workflow**

`Claude Code Review` is the name of the pull request review workflow shown in the Claude Code Base Action README. It triggers on `pull_request` events of types `opened` and `synchronize`, runs on `ubuntu-latest`, and checks out the code with `actions/checkout@v6` and `fetch-depth: 0`. A later step runs `anthropics/claude-code-base-action@beta` with a prompt that asks Claude to review the PR changes for code quality, potential bugs and performance issues, and to write the review as markdown text.

```yaml
name: Claude Code Review

on:
  pull_request:
    types: [opened, synchronize]

jobs:
  code-review:
    runs-on: ubuntu-latest
    steps:
      - name: Checkout code
        uses: actions/checkout@v6
        with:
          fetch-depth: 0
```